**One test for adding the beta header**

When reviewing the Claude API calls in a Linked billing integration, check each request for `billing_policy`. If the request sends it, a beta header is required. If it doesn't, the request can go without that header. Linked billing, which charges requests to a customer's Claude organization after the customer approves the developer's app, is in beta, and the header to add on `billing_policy` requests is `user-profiles-billing-2026-10-01`.